**The `/claude-api` skill seems to have two guides on lowering a Claude app's cost. Which applies to me?**

It depends on whether you have an eval. The cost-optimization guide is a checklist for the case where there is none. The cost-hillclimb guide is the one to follow inside an eval hillclimb loop, the cycle of changing something, rerunning a fixed eval and comparing results.

If cutting cost is the goal of your `/claude-api hillclimb` run, and more than a ceiling on what the loop spends, read the cost-hillclimb guide before planning rounds. It narrows the loop to the cost objective with a lever search order that starts with caching health and a prompt audit, along with pre-registered adoption gates and cost-specific stopping rules.